Omar's script for summarizing his organization's federated access rules treats the response body as a bare list. It tries to loop over the top level of the JSON and finds two keys where he expected rules.

The Claude API's List Federation Rules endpoint, `GET /v1/organizations/federation_rules`, wraps its results in an object. The `data` field is an array of FederationRule objects, and `next_page` is either a string or null. A response with no rules and nothing further to fetch would have this shape:

```json
{
  "data": [],
  "next_page": null
}
```

Omar changes the loop to run over `data`. He also types `next_page` as nullable: a string is an opaque cursor for the next page, and null signals that no results remain. The endpoint requires an `org:admin` OAuth access token and does not accept Admin API keys.